**Q: I've got my user OAuth token for Zoom. What do I actually call to post a chat message as that user, and which scopes go with it?**

Call `POST https://api.zoom.us/v2/chat/users/me/messages`, the Zoom Team Chat API endpoint for sending a message as the authenticated user. The `build-zoom-team-chat-app` skill in the Zoom plugin for Claude lists two scopes for this API: `chat_message:write` and `chat_channel:read`. Its quick-start example, where `accessToken` holds the OAuth access token, posts to a channel like this:

```javascript
const response = await fetch('https://api.zoom.us/v2/chat/users/me/messages', {
  method: 'POST',
  headers: {
    'Authorization': `Bearer ${accessToken}`,
    'Content-Type': 'application/json'
  },
  body: JSON.stringify({
    message: 'Hello from CI/CD pipeline!',
    to_channel: 'CHANNEL_ID'
  })
});
```